**Comparing tool groups in the Chargebee plugin for Claude**

The Chargebee plugin in the Claude marketplace lists 24 tools. Two of them, `docs_explanation_agent_as_tool` and `code_generation_agent_as_tool`, are agent tools. The remaining 22 are lookup tools, divided among six name prefixes of uneven size.

| Prefix | Number of tools |
|---|---|
| `products_lookup` | 8 |
| `customer_lookup` | 4 |
| `invoice_lookup` | 4 |
| `subscription_lookup` | 3 |
| `data_lookup` | 2 |
| `payment_intent_lookup` | 1 |

Three of these groups show how the naming varies.

The product group is the largest. After the `products_lookup-` prefix come two names that start with "search" (`search_plans_tool`, `search_addons_tool`), four that start with "retrieve" (`retrieve_plan_tool`, `retrieve_addon_tool`, `retrieve_item_tool`, `retrieve_item_price_tool`) and two that start with "list" (`list_item_prices_tool`, `list_items_tool`).

The customer group is half that size. It has one "retrieve" tool, `customer_lookup-retrieve_customer_tool`, and one "list" tool, `customer_lookup-list_customers_tool`. Its other two tools use the verb "fetch": `customer_lookup-fetch_customers_via_email_tool` and `customer_lookup-fetch_customers_via_company_tool`.

The data group differs from both, because its two tools concern metadata. They are `data_lookup-get_filter_conditions_metadata_tool` and `data_lookup-get_response_field_metadata_tool`, and both names use the verb "get".

Across all 22 lookup tools, "search" appears only in the product group, "fetch" only in the customer group and "get" only in the data group.